Does a second VM need its own token or its own certificates? Not for Claude Platform MCP tunnels (research preview) run with Docker Compose, where one set of credentials covers every replica. Adding a host takes three actions. First, copy over the deployment directory. Second, set `TUNNEL_TOKEN`, using `$(sudo cat data/tunnel-token)` if you installed with programmatic access or the token you copied from the Claude Console if you installed manually. Third, run `docker compose up -d`. The directory to copy is `mcp-tunnel/`.